**Thinking blocks that Claude Sonnet 5.6 can read**

Claude Sonnet 5.6 reads thinking blocks, the reasoning stored in a conversation's history, from Claude Opus 5.5 and Claude Opus 5. Claude Sonnet 5.5 can't read blocks from those two models. As a result, a Claude API conversation keeps its reasoning when it moves to Claude Sonnet 5.6 from Claude Opus 5.5, Claude Opus 5 or Claude Sonnet 5.5. Claude Opus 5.6 is not in that group: a conversation that moves from it to Claude Sonnet 5.6 doesn't keep its reasoning.